**Three messages in a row have an identical `created_at` in my Compliance API local session transcript. Are those duplicates? What should I dedupe on?**

They are most likely distinct messages. The local session messages endpoint for Claude Enterprise organizations reconstructs transcripts from captured Claude API calls, and every message rebuilt from one inference call carries that call's timestamp. A user prompt and the assistant reply to it can therefore both read `2026-07-09T14:02:11Z`.

Use the message `id` to identify a message; it is stable while the turn is retained. For sequence, keep the order in which the endpoint returned the messages, for example by storing each one's position. Re-sorting by timestamp cannot order messages that share a `created_at` value.